**Committed-use discounts and workspace spend limits**

Committed-use discounts and workspace spend limits are two examples of commercial pricing for the Claude API, meaning pricing that no request parameter sets. Because they are not controlled from an API request, the Claude Cookbook guide "Cost Optimization on the Claude API" treats them as out of scope. That guide concentrates on API cost levers such as prompt caching, output token management, the Batch API, and model and effort selection.